**Reading a whole list of plugins, versions, or marketplaces**

Up to 1,000 versions or marketplaces fit in one page of a Plugins API list in a Claude Enterprise organization, while plugins, installation settings, and shares stop at 100. Without a chosen size you get up to 20 rows, the smallest size allowed is 1, and the newest items come first. The `limit` parameter sets the size. To continue, copy the cursor from the response into the `page` parameter exactly as received, never building or editing it. The list is finished when that cursor, `next_page`, is `null`.